# How to choose a default model in Claude Desktop on 3P while keeping the full discovered list

In Claude Desktop on third-party (3P), the model picker comes from the administrator's configuration. Model discovery fills the picker from the provider's own model list when the `inferenceModels` key is unset and the provider and credential kind support discovery. From version 20.24353.0, the `defaultModel` key lets you decide which of those discovered models new sessions start on, while the picker still offers all of them.

1. **Update the devices.** Versions before 20.24353.0 don't recognize `defaultModel`, so roll out the update before the configuration.
2. **Pick a model that every user may use.** A gateway can list a model and still refuse it to a particular user. That user's new sessions then fail until the user picks another model.
3. **Leave `inferenceModels` unset and add the key:**

```json
{
  "defaultModel": "claude-sonnet-5"
}
```

4. **Decide how exact the ID must be.** The plain ID `claude-sonnet-5` also matches your provider's ID for that model when it carries a date or a prefix, and `global.` is one of the prefixes that match. If sessions should start in one geography, write the provider's full ID:

```json
{
  "defaultModel": "eu.anthropic.claude-sonnet-5"
}
```

5. **Tell users what to expect.** Changing `defaultModel` can replace a user's earlier choice of model once.

The key has no effect on the Claude add-in for Microsoft 365 or on Claude Code in a terminal.